# Worked example: a first Claude Code session in Manual mode

Dana has cloned a repository and opens an interactive Claude Code session in it, using Manual mode, the permission mode that begins with read-only permissions.

**Startup.** The folder isn't trusted yet, so the workspace trust dialog appears. The project's `.mcp.json` defines a Model Context Protocol server, which has a separate approval prompt that some sessions skip. A `-p` session would have shown neither prompt.

**Looking around.** Claude runs `ls`, `cat` and `git status`. They belong to the built-in set of read-only commands, so Dana sees no prompt.

**Reading a sibling folder.** Claude's file tools need a shared library that sits outside the starting folder and its subfolders, so Claude Code asks. Dana adds the library as an additional directory, which lets Claude read it without the prompt. Some of Claude Code's own files, such as auto memory files, are read and written without asking. The boundary is only a prompt: a Bash command that Dana approves can write wherever Dana's account can, unless sandboxing restricts it.

**Consulting a web page.** Claude uses the WebFetch tool. As with most fetches, a separate model call reads the page and hands Claude its answer rather than the raw content.

**Making the fix.** Claude asks before editing a file and again before running tests. Dana approves the edit once and allows the test command from then on. Safe commands used often can be allowlisted for a user, a codebase or an organization to limit prompt fatigue. Dana is still responsible for checking proposed code and commands before approving them.